**We have last quarter's spreadsheet that everyone loved. Is it any use when writing a rubric for a Claude Managed Agents outcome, or should I draft criteria fresh?**

Use the spreadsheet. A rubric is the required markdown list of criteria that the grader scores in a Claude Managed Agents outcome (beta), and starting from an example often produces better results than writing criteria with nothing to start from. The approach has three steps:

1. Give Claude the known-good artifact, in your case the spreadsheet.
2. Ask Claude to analyze what makes that content good.
3. Turn the analysis into the rubric.

While converting, phrase each point as an explicit, gradeable criterion, because vague lines lead to noisy evaluations.